**Q: I figured the span for a web fetch in Claude for M365 would contain the page itself. All I see is a host and a number. What am I looking at?**

That is the expected record. `tool.output`, a content attribute on the `agent.tool_execution` span sent to your custom OpenTelemetry collector, holds the serialized tool output, truncated per the attribute size cap. `tool.output_chars` gives the full output length in characters. Three tools record a summary:

- `web_search`: the number of results and the API's error code, or `ok`.
- `web_fetch`: that code, the host, and the length of the page's data in characters. For a PDF, this is the length of its base64 text.
- `tool_search_tool_bm25`: the number of results.

Web fetch and tool search run only with a Claude account sign-in.